**Q: A pull-request comment shows up in a remote session transcript I exported with the Claude Compliance API. So the session read that comment, correct?**

The entry does not prove that. If its `delivery.type` is `queued_notification`, it is a notification that was placed in the session's notification queue, and the transcript includes it whether or not the session has read it. A pull-request comment is a typical example.

What the object does tell you is where the notification came from and when it was queued. `origin` names the place it came from, for example `github_webhook`. `queued_at` is the time it entered the queue, in RFC 3339 format as the server recorded it, and it is null when the server recorded no time.